Organization settings > Billing is the page where the payment method for a Claude Team plan gets updated. The person who makes the update is an organization Owner. One related detail matters for taxes: the billing address determines the organization's tax jurisdiction. Anthropic's Help Center article "Understanding your billing address and tax calculation" explains how to view or update that address.